The value `"excluded"` for `response_inclusion` trims a Claude API response. When a completed code execution call in that response consumed a web fetch result, the nested pair made of the `server_tool_use` block and its result block is dropped entirely. It is meant for agentic workflows with no need for raw page content. Token usage does not change, because what Claude reads is the code's output, not those blocks. The setting needs `web_fetch_20260318` or later.

```json
{
  "tools": [
    {
      "type": "web_fetch_20260318",
      "name": "web_fetch",
      "response_inclusion": "excluded"
    }
  ]
}
```